A startup's lead developer has been claiming monthly API credits through his Claude Ultra plan to test a prototype. The company is now upgrading to a Team plan, and he wants to know who claims credits afterward and when.

For someone who claimed monthly API credits on a Claude Max or Ultra plan, upgrading to Team ends the Max/Ultra link. The team's credits are claimed by a Team Owner or Primary Owner, and they become claimable once the Team plan has been active for seven days. If he holds one of those two roles, he can make the claim himself after the seventh day; otherwise he should ask a colleague who does. His testing schedule should account for that seven-day period after the Team plan starts.